An agricultural software team finished swapping the link between Claude and its crop records service. The old tunnel is archived, but leftover credentials still sit in a Kubernetes cluster and on a Linux host.

Deleting them is the last step in replacing an MCP tunnel marked "This is a beta tunnel" in Claude Enterprise. It applies to each install of the old tunnel, and the location depends on how it was deployed:

- **Helm:** delete the old install's Secret. By default it is called `mcp-tunnel` and lives in the `mcp-tunnel` namespace.
- **Docker Compose:** delete the old install's `data/` directory, giving its full path.

The replacement install is named `mcp-tunnel-3`, so none of the deletion commands should contain that name. A removal command that names it acts on the new install.